The `credentials` argument of `anthropic.Anthropic` in the Anthropic Python SDK accepts a `WorkloadIdentityCredentials` object, which is how a SPIFFE workload supplies a token provider for Claude API access. The provider is a function that takes no arguments and returns the JWT-SVID, the workload's signed identity token, as a `str`. The example builds it with py-spiffe.

```python
import os
import anthropic
from anthropic import WorkloadIdentityCredentials
from spiffe import JwtSource

jwt_source = JwtSource()


def fetch_jwt_svid() -> str:
    return jwt_source.fetch_svid(audience={"https://api.anthropic.com"}).token


client = anthropic.Anthropic(
    credentials=WorkloadIdentityCredentials(
        identity_token_provider=fetch_jwt_svid,
        federation_rule_id=os.environ["ANTHROPIC_FEDERATION_RULE_ID"],
        organization_id=os.environ["ANTHROPIC_ORGANIZATION_ID"],
        service_account_id=os.environ["ANTHROPIC_SERVICE_ACCOUNT_ID"],
        workspace_id=os.environ.get("ANTHROPIC_WORKSPACE_ID"),
    ),
)
```